**Comparing Zoom's five classic recording scopes**

The `classic-scopes.md` file in the Zoom plugin for Claude, part of Anthropic's knowledge-work-plugins repository, describes five classic OAuth scopes for Zoom recordings.

| Scope | Description | APIs listed |
|---|---|---|
| `recording:read` | View your recordings | 7 |
| `recording:read:admin` | View all user recordings | 7 |
| `recording:write` | View and manage your recordings | 11 |
| `recording:write:admin` | View and manage all user recordings | 12 |
| `recording:master` | View and manage sub account's user recordings | 15 |

**Read against read-admin.** Five APIs are common to both: Get a meeting transcript, List all recordings, Get meeting recording settings, Get registration questions, and List recording registrants. `recording:read` completes its list with Get meeting recordings and Get a meeting's archived files. `recording:read:admin` has List archived files and Get archived file statistics in their place.

**Write against write-admin.** `recording:write` covers deleting meeting or webinar recordings, recording files and transcripts, and recovering meeting recordings or a single recording. It also covers getting a meeting transcript, updating meeting recording settings, updating an archived file's auto-delete status, creating recording registrants, updating a registrant's status and updating registration questions. `recording:write:admin` repeats all eleven and adds Delete a meeting's archived files.

**Master against the rest.** `recording:master` mixes retrieval and management for sub accounts. Its list includes List all recordings, List an account's recordings, List archived files and Get meeting recordings, along with deleting and recovering recordings, getting and updating meeting recording settings, and handling recording registrants and registration questions. Get a meeting transcript is listed under the other four scopes but not under `recording:master`.